A freelance web developer keeps submitting changes to her client's project, only to have them sent back with problems she feels could have been caught earlier. She wants a way to test the work before anyone else is asked to look at it.

One announced topic of Anthropic's webinar "How the Claude Code team does code review," scheduled for November 18, 2026, concerns that stage: how to verify work before a pull request exists, that is, before the change is formally proposed for review. The announcement names two means. The first is checks that Claude can run. The second is a fresh-context review of the diff, where the diff is the set of differences the change makes to the code. Both come ahead of the pull request, which is the point at which her client's reviewers would first see her work.